Puzzled by a rejected write, a developer at a telecom carrier tries an experiment: she reads the Claude configuration used for incident paging and sends the identical values back. Even that no-op fails with `400`.

The Claude Tag API (beta, Claude Enterprise organizations only) explains why in `error.details.error_code`, which reads `bundle_on_call`. The message is:

```text
bundle_id: the on-call bundle is edited in claude.ai
```

A Bundle is the object that holds instructions, repositories, plugins, credentials, and domain entries, and this one is part of the organization's on-call setup. The API turns away a change request for it even when the request would alter nothing, so adjusting the payload won't help. The edit has to be made in claude.ai. Her script can skip this Bundle when it sees the code and tell an admin where to go.